Priya maintains a small internal HTTP wrapper for her logistics company's agent services on Amazon Bedrock. She is adding a function that looks up a container of agent memories, and she has to decide which headers the function should let callers set and what types to give them.

The call she is wrapping is Retrieve a Memory Store, a beta Claude Managed Agents endpoint on Amazon Bedrock at `GET /anthropic/v1/memory_stores/{memory_store_id}`. It lists two headers, and both are optional. The first, `anthropic-version`, is a string. The second, `anthropic-beta`, is an array of `AnthropicBeta` values, so her wrapper should model it as a list and not as a single value. The documented example request sets both:

```
anthropic-version: 2026-10-21
anthropic-beta: managed-agents-2026-04-01
```